**If the call succeeds with our own key, why touch it?**

*A helper script in our `limited` Managed Agents sandbox calls the Claude API with our organization's key. No errors after migrating. I assumed the agent's budget caps it anyway.*

That assumption is the problem. In Claude Managed Agents (beta), the agent's tool settings, approvals, and budget do not apply to calls that sandbox code makes with an API key or access token from the session's organization, the one that runs the session. Your script sits outside all three controls, working or not. Move the call out, for example into a narrow custom tool that your application runs and whose input it checks, then remove the key, even if it's in a vault. For the same reason, don't swap another organization's key for your own as a migration shortcut.